The run command for `simulate.py`, the simulation script in the Clinical Trial Forecast skill (anthropics/life-sciences), is fixed by the skill's simulation brief:

```
python3 simulate.py --n-sims {{n_sims}} --seed 1 --out results.json
```

Here `{{n_sims}}` is the template placeholder for the number of simulations. The command must run end to end in under 60 minutes, and a longer run is to be split into pieces that each write their own file. The agent starts it in the background with bg.py, because its bash tool stops any single command after about 5 minutes.